**`Write` tool input in a Claude Code PreToolUse hook**

`Write` is the Claude Code tool that creates a file or overwrites one. A PreToolUse hook, a handler that Claude Code runs before a tool call, receives the call's arguments in `tool_input`. For `Write` there are two string fields: `file_path`, the absolute path of the file to write, and `content`, the text to write into it.

```json
{
  "hook_event_name": "PreToolUse",
  "tool_name": "Write",
  "tool_input": {
    "file_path": "/path/to/file.txt",
    "content": "file content"
  },
  ...
}
```

Claude Code expands `~` and relative paths before hooks run, so `file_path` is always absolute.